Three occurrences end an agent's wait while tools are running in Claude Managed Agents: an incoming message, output from a script, or the end of a script. A script here is short code that the agent writes to call tools. After any of the three, the agent may reply, launch further scripts, or go back to waiting. This cycle applies to sessions created with the async tools beta turned on.